**Seeing two Claude Code sessions at the same time**

Keeping two conversations visible in Claude Desktop's Code tab depends on which key is held while clicking a session. Option-click (macOS) or Alt-click (Windows) in the sidebar puts the session next to the current one. Cmd-click (macOS) or Ctrl-click (Windows) opens it in a separate window. The mouse-only route is to right-click the session and select **Open in**, then pick **Split view** for the side-by-side layout or **New window** for the separate window.